# Worked Example: Following a Zoom Chatbot from Installation to Removal

This example traces a hypothetical bot through the Zoom Chatbot API events described in the Team Chat webhook events reference of the partner-built Zoom plugin for Claude, found in Anthropic's knowledge-work-plugins repository. The bot's webhook handler, the code that receives event requests, applies that reference's handler checklist along the way.

**The bot arrives.** It is added to an account, and according to the reference the handler receives `bot_installed`. The checklist has the handler verify the request according to Zoom's verification guidance and then parse the payload with care, as untrusted input.

**A user starts talking.** When someone sends the bot a message, the event is `bot_notification`. Had the user triggered a command instead, the event type would have been the same.

**The user clicks a button.** This interaction arrives as `interactive_message_actions`. The checklist tells handlers to route by event type and by action values, so the handler considers both when choosing which code to run.

**A form comes in.** Submitting a form produces `chat_message.submit`. Suppose that processing this form involves heavy work. The checklist says to respond quickly and to do heavy work asynchronously if needed, so the handler replies promptly and runs the processing separately.

**The bot leaves.** Removal of the bot produces `app_deauthorized`, the event that is also sent when the app is deauthorized. The checklist makes no exception for any event type, so this request is verified and its payload treated as untrusted like the earlier ones.